**The pinned key and the app proxy in Claude Desktop on 3P**

"The pinned key" is the short name for either of two managed configuration keys in Claude Desktop on 3P: `egressProxyUrl`, which names a proxy, or `egressProxyPacUrl`, which names a PAC (proxy auto-configuration) script. Both keys need Claude Desktop 1.44121.1 or later. "App proxy" builds on that term. It is the proxy that comes from the pinned key when one is set. With no pinned key, it is the proxy from the operating system's proxy settings. PAC rules are applied per request.